Claude Sonnet 4.6 handles two input types, text and images, and one output type, text. Its context window holds 1M tokens, and a synchronous Messages API response can reach 128K tokens. Those two limits match the current lineup exactly: Claude Fable 5.2, Claude Opus 5.6, Claude Sonnet 5.6 and Claude Haiku 5.5 each offer 1M tokens of context and 128K tokens of synchronous max output.